Picture a business with several customers on Claude, most of them using the business's bucket and key and one holding a bucket and key of their own. Should the business's bucket or key fail, each customer whose traffic uses it is affected. Should the one customer's bucket or key fail, the effect usually stays with that customer. This difference in reach comes with a customer's own bucket and key in Enterprise Frontier Safeguards (EFS).